Competitors' products, future company plans and unauthorized commitments are off limits under the prompt of Anthropic's Python insurance chatbot for the Claude API. The assistant is instructed not to mention a rival's products or services, not to speculate about upcoming offerings, and not to make promises or enter agreements without authority, since its role is information and guidance only. Two more rules open the list:

```text
1. Only provide information about insurance types listed in our offerings.
2. If asked about an insurance type we don't offer, politely state
that we don't provide that service.
```

All five numbered rules make up the string `ADDITIONAL_GUARDRAILS`.